CLAUDE.md files are one way to give Claude the context it needs when working in Claude Code, Anthropic's agentic coding tool. Prompting habits are the other approach paired with them. Claude Academy presents both under the topic "Giving Claude context" and links to a guide on code.claude.com that covers CLAUDE.md and prompting habits together.